**Q: I'm writing error handling for member removal on the Claude API and want to branch on every 403 case the endpoint defines. Which codes should I match?**

Remove User (`DELETE /v1/organizations/users/{user_id}`) has two endpoint-specific error codes that come with HTTP status 403:

- `api_key_requester_unconfirmed`
- `sandbox_egress_restricted`

Because both share the same status, tell them apart by reading `error.details.error_code` in the response body, which is where the endpoint's codes appear. Keep a fallback branch as well, since any Claude API method, including this one, can also return the general HTTP errors.